An API key or profile for the workspace is the credential that the Anthropic Terraform provider needs for Claude Managed Agents resources like agents, environments, and vaults. Three other areas call for an Enterprise Admin API key that has the relevant feature's scopes. Those areas are RBAC (role-based access control), plugin marketplaces, and Claude Tag.